**`control` versus `action` on Security posture activities: what's the difference?**

`control` tells you which thing the activity is about, and `action` tells you what happened to the statement made about it.

In an `org_security_control_attestation_updated` activity from the Compliance API Activity Feed, `control` names a security control, meaning one recommended setting or practice. `directory_sync_enabled` is an example. A control can have an attestation, which is a person's recorded statement about that control, and `action` describes what happened to that attestation.

```json
{
  "control": "directory_sync_enabled",
  "action": "attested"
}
```

In this excerpt, `attested` means an attestation was recorded for `directory_sync_enabled`, which had none before. To learn what the person actually stated, read the activity's `status` field.